**What does a memory call from Claude look like?**

*I want to parse Claude's memory requests. What shape do they have?*

On the Claude API, a memory tool call arrives as a `tool_use` block with `"name": "memory"`. In `view` calls, the `input` object holds a `command` and a `path`. This one lists the memory directory:

```json
{
  "type": "tool_use",
  "id": "toolu_01C4D5E6F7G8H9I0J1K2L3M4",
  "name": "memory",
  "input": {
    "command": "view",
    "path": "/memories"
  }
}
```

Reading a file uses the same command with a file path as the input:

```json
{
  "command": "view",
  "path": "/memories/customer_service_guidelines.xml"
}
```

Since `view` serves both purposes, your application returns a listing when the path is a directory and the contents when it is a file.